**`vaults.create`, `credentials.create`, `sessions.create`: the order (Claude Managed Agents, Ruby)**

These three beta methods of the Ruby SDK run in sequence to supply MCP server credentials to Claude Managed Agents. `client.beta.vaults.create` makes the vault, the container for credentials. `client.beta.vaults.credentials.create` takes `vault.id` and adds a credential to it. `client.beta.sessions.create` receives the same ID in `vault_ids` and attaches the vault to the session. In this sketch, `auth` stands for the credential's auth hash, such as one of type `"mcp_oauth"`.

```ruby
vault = client.beta.vaults.create(display_name: "Alice",
  metadata: {external_user_id: "usr_abc123"})

client.beta.vaults.credentials.create(vault.id,
  display_name: "Alice's Slack", auth: auth)

session = client.beta.sessions.create(
  agent: agent.id,
  environment_id: environment.id,
  async_tools: {type: "enabled"},
  vault_ids: [vault.id]
)
```